**How to attach a Claude Tag Bundle to Slack**

A Bundle in the beta Claude Tag organization API holds Plugins, repositories, credentials, and domains. To make it usable in Slack, you attach it to a channel or a workspace. Each attachment is represented by a Bundle Target.

1. **Choose the scope.** Attach Bundle accepts either a Slack channel or a Slack workspace. If you attach to a workspace, the Bundle can be used in the workspace and in every channel in it.

2. **Confirm that the destination is set up.** The channel or workspace must already be set up, because attaching never sets a channel up.

3. **Rule out group direct messages.** A group direct message takes no Bundle, and the request returns 400.

4. **Send the request.**

   ```
   POST /v1/organizations/claude_tag/bundles/{bundle_id}/targets
   ```

   When the Bundle is already attached to that channel or workspace, the response is the existing Bundle Target.

5. **Check the result.** List Bundle Targets uses GET on the same path:

   ```
   GET /v1/organizations/claude_tag/bundles/{bundle_id}/targets
   ```

   It returns the Slack channels and Slack workspaces the Bundle is attached to, ordered newest first by `created_at`.

Read that list with one limit in mind. It covers only channels and workspaces that your organization owns. If the Bundle is attached to anything else, no Bundle Target exists for that attachment, so it does not appear in the response.